**A colleague's directions don't match the screen**

Diego maintains infrastructure scripts in a Linux distribution on his Windows workstation. A teammate told him to look for a **Runs on** menu in Claude Code Desktop to get Claude working there, but the teammate's prompt box sits in the middle of the window and Diego's is somewhere else.

A WSL session, a Code tab session that runs inside a WSL 2 distribution, is started differently depending on where the prompt box is. For any position other than the middle of the window, Diego starts a new session in the Code tab and opens the environment selector, the control for choosing where the session runs. It is under the prompt box, or above the box in the earlier layout. His installed WSL 2 distributions appear there under **WSL**, and he picks the one that holds his scripts.